A yoga instructor wants a small web app where students can see her class schedule. She has never written code, and the idea of putting something on a server is as foreign to her as the programming itself. What she needs is a way to describe the app in ordinary sentences and have the technical work handled for her.

Lazy AI is a platform built for people in her position. According to Anthropic's case study of the company, Lazy AI uses Claude to lower the barrier to entry for web development. The platform automates complex tasks such as code generation and cloud deployment, which means getting an app running on remote servers. Users, including those with limited technical skills, build functional web applications through simple conversational prompts. The instructor would type what she wants the app to do and let the platform handle the code and the deployment.